Self-hosting the service that receives Claude API spans means making it answer HTTPS on port 443, since that is the protocol and port the Claude API requires of a telemetry endpoint. One approach changes the receiving service's own configuration so that it accepts HTTPS on 443. The other leaves the service behind a reverse proxy or load balancer. A team running an OpenTelemetry Collector has to take one of these steps, because the default port of the Collector's OTLP/HTTP receiver is 4318.